Defending mission-critical systems is a goal Anthropic says it pursues by partnering with the organizations that are responsible for the most critical software and infrastructure in the world. According to Anthropic's cybersecurity solutions page, the partnerships span a range. At one end is the hardening of systemically important code, carried out through Project Glasswing. At the other is research on the defense of cyber-physical systems, conducted with Pacific Northwest National Laboratory, abbreviated PNNL.